The Claude Academy connector's endpoint is exactly https://academy.claude.com/mcp, and a trailing slash is fine. If the connector isn't responding or shows a connection error, open that URL in a browser. A short JSON configuration means the server is up and the fault lies on the client side. Check that the connector is enabled in the chat's tools menu or, in Claude Code, run `/mcp`. When the network blocks academy.claude.com, ask the IT team to allow it.